**Meeting minutes: prompt caching for two Claude API features**

*Present:* Ilse (backend), Ravi (product), Tomasz (evaluation).

**1. Headline suggester.** Ravi reported that spending fell sharply after prompt caching, which reuses the unchanged start of a prompt (the prefix), was enabled, and asked why editors felt no speed-up. Ilse said the prompt is short, and on a short prompt the time saved can be too small to measure however large the cost saving. *Agreed:* caching is not a latency lever for this feature and comes off the latency plan. Keeping it will be judged on cost alone.

**2. Style-guide checker, prompt order.** The article text currently precedes the long style guide. Ilse proposed static content first and varying content after it, with the `cache_control` markers placed by a deliberate design. Tomasz noted that moving text changes the prompt the model reads. *Agreed:* the reordering ships only after a run on the eval.

**3. Style-guide checker, first request after a quiet spell.** Editors returning from lunch wait on that request. Three measures cover the gap: pre-warming the cache, choosing a longer cache duration (TTL), and sending keep-alives. Ravi asked whether to pre-warm the overnight archive job too. Ilse said no, because pre-warming belongs only where a user sees the first request's wait, and nobody watches that job. All three measures are billed. *Agreed:* no choice yet.

**Actions.**
- Ilse: draft the new prompt order and the marker placement.
- Tomasz: run the eval on the old and new order.
- Ravi: for pre-warming, a longer TTL and keep-alives, list each cost beside the seconds saved.